**Q: What's the story about the prototype that started on a drive home?**

It comes from Mark Mollenkopf, Director of Software Engineering at Mid-Ohio Food Collective, in Anthropic's case study of the food bank. One of his business analysts visited a food bank and then talked with Claude in voice mode while driving back. In Mollenkopf's words: "Our business analyst spent several hours at a food bank in northeast Ohio, and on his two-and-a-half-hour drive home, he had a Claude conversation. By Monday morning, he had a working prototype to send to me." The case study summarizes it as a field visit turned into a working prototype over one weekend.